**Q: I see `supportedDialogKinds` in the browser SDK's `query()`. Can I just fill in the list, or does it need anything else?**

It needs a companion option. Version 0.3.307 of the Claude Agent SDK for TypeScript added `supportedDialogKinds` to `query()` in the browser SDK, and the list is sent on the `initialize` request. A non-empty list requires `onUserDialog`, so whenever you name at least one dialog kind, you must supply `onUserDialog` as well.

The requirement was stated only for a non-empty list. In practice, add the two options together: put the dialog kinds that your browser app supports in `supportedDialogKinds`, and provide `onUserDialog` with them. Version 0.3.307 or later is needed.